# Questions Go developers ask about OpenTelemetry and the Claude API

**When does the tracer provider have to exist?**

A tracer provider is the OpenTelemetry object through which spans, the timed records of individual operations, get created and exported. The Anthropic Go SDK traces through such a provider, and it must be registered before the first SDK call that you want traced. Registering it during program startup with `otel.SetTracerProvider(provider)` satisfies that ordering.

**Why is a propagator needed as well?**

A propagator writes trace context into outgoing request headers. OpenTelemetry for Go does not register one by default, so the application has to do it:

```go
otel.SetTextMapPropagator(propagation.TraceContext{})
```

If that line is missing, the SDK's requests carry no `traceparent` header, and the spans produced by the Claude API have no way to join your trace.

**Can one client stay out of tracing altogether?**

Yes. Pass `option.WithoutOpenTelemetry()` when constructing it, and that client has OpenTelemetry turned off:

```go
quietClient := anthropic.NewClient(option.WithoutOpenTelemetry())
```

**What if the program calls the Claude API over raw HTTP, or through some client other than the Anthropic SDK?**

In that case your code puts the trace context on the request itself. With `ctx` holding the active span and `req` being the outgoing request, inject the context into the headers before sending:

```go
propagation.TraceContext{}.Inject(ctx, propagation.HeaderCarrier(req.Header))
```

The Claude API spans for that request can then connect to your own trace.